An internal status board at a car-rental company shows a card for each Claude throughput ceiling. The card title comes from a friendly label in the response, and the card for batch jobs renders with a blank heading.

The board reads the Rate Limits API, part of the Claude Admin API. Every entry has a `group` object identifying its rate limit group, and two fields are always there: `type`, one of the `group_type` values, and `id`, an opaque identifier prefixed with `rlg_`. Only `model_group` entries add `display_name`. A batch group looks like this:

```json
{ "type": "batch", "id": "rlg_01Wn3pBz6kCg9vHtQ7mLxD5a" }
```

The board can fall back to `type` when no label exists. `display_name` holds Anthropic's current label, such as `Claude Sonnet 4.x`. It is meant for display and might change, so the board shouldn't build logic on it.